# Worked example: converting an `override_prompt` template to Claude Code Action v1.0

Claude Code Action (`anthropics/claude-code-action`) runs Claude Code on GitHub pull requests and issues. Suppose a v0.x workflow asks for a security analysis through `override_prompt`, filling in details with template variables:

```yaml
- uses: anthropics/claude-code-action@beta
  with:
    override_prompt: |
      Analyze PR #$PR_NUMBER in $REPOSITORY
      Changed files: $CHANGED_FILES
      Focus on security vulnerabilities
```

Version 1.0 replaces this input with `prompt`, and GitHub context variables take the place of the template variables. The repository comes from `${{ github.repository }}` and the pull request number from `${{ github.event.pull_request.number }}`:

```yaml
- uses: anthropics/claude-code-action@v1
  with:
    prompt: |
      REPO: ${{ github.repository }}
      PR NUMBER: ${{ github.event.pull_request.number }}

      Analyze this pull request focusing on security vulnerabilities in the changed files.

      Note: The PR branch is already checked out in the current working directory.
```

The two labelled lines at the top follow the advice of the project's migration guide. Context variables are available in the prompt, but the guide recommends the standard `REPO:` and `PR NUMBER:` format for consistency.

Supplying `prompt` also settles how the step runs. The action detects its mode automatically, and a `prompt` puts it in automation mode, where it executes immediately without waiting for an @claude mention. That behavior suits PR automation like this analysis, as well as scheduled tasks.

Automation mode does not create tracking comments (comments that show progress) by default. If you need them, the migration checklist offers an optional step: add `track_progress: true`. That input works only with certain pull request and issue events and causes an error with unsupported ones. The checklist's final item is to test the converted workflow in a non-production environment.